`sandbox_egress_restricted` is an error code that the Claude API's beta Delete Organization Webhook Endpoint method can return. It arrives with HTTP status 403, and it appears as the value of `error.details.error_code` in the response body. It is not the only possible failure: like any method, `DELETE /v1/organizations/webhooks/{webhook_endpoint_id}` can also return the general HTTP errors.